A webinar platform captures slides at 1920x1080 and 3840x2160 px, and its developer worries that 4K frames will cost four times as much as HD ones.

Claude caps that cost. An image larger than a model's long-edge limit or its limit on visual tokens (28×28-pixel patches) is downscaled before processing, to the largest size that fits while preserving aspect ratio.

On the high-resolution tier (Claude 4.7 and later models; 2,576 px, 4,784 tokens), a 1920x1080 px slide is not resized and costs 2,691 tokens. A 3840x2160 px slide becomes 2576x1449 px and costs 4,784 tokens. On the standard tier (all other models; 1,568 px, 1,568 tokens), both sizes become 1456x819 px at 1,560 tokens.

Screenshots and zoom images returned to the computer use and browser use toolsets in a `tool_result` are the exception: oversized ones are rejected with a validation error.